**Q: Checking my understanding: for a Zoom Scribe batch job, status and cancellation use the same URL, just GET versus DELETE?**

That's correct. The Zoom AI Services API exposes both operations on the path template `/aiservices/scribe/jobs/{jobId}`, as listed in the AI Services reference of the Zoom plugin, a partner-built Claude plugin in Anthropic's knowledge-work-plugins repository:

```
GET    /aiservices/scribe/jobs/{jobId}   getBatchJobStatus
DELETE /aiservices/scribe/jobs/{jobId}   cancelBatchJob
```

GET returns the batch job's status under the operation ID `getBatchJobStatus` ("Get Batch Job Status"). DELETE cancels the job under the operation ID `cancelBatchJob` ("Cancel Batch Job"). In each case `{jobId}` is the placeholder for the ID of the batch job you want to check or cancel.